**Q: Our reps each own a different patch of accounts, and I'd hate for them to have to spell out their territory every time they ask Claude something. How does the Common Room plugin know which accounts belong to whom?**

Your reps don't need to restate it. In the partner-built Common Room plugin, every skill that scopes to a user's territory automatically fetches an object called `Me` from Common Room. The `Me` object supplies the user's profile, their role and their "My Segments", so queries default to that person's territory. Account research is one example: the `account-research` skill automatically scopes to "My Segments." The plugin, which lives in the anthropics/knowledge-work-plugins repository, documents the details in `references/me-context.md`.